**Palette rules in `<frontend_aesthetics>`**

`<frontend_aesthetics>`, a system prompt sample that Anthropic pairs with its frontend guidance for Claude Opus 4.5 and Claude Opus 4.6, takes a clear position on color. It tells Claude to commit to one cohesive aesthetic and to use CSS variables for consistency. It rates dominant colors with sharp accents above timid, evenly distributed palettes, and it points to IDE themes and cultural aesthetics for inspiration. Purple gradients on white backgrounds are singled out as a clichéd scheme to avoid.